**`watchPaths` in FileChanged hook output**

`watchPaths` is a field that a Claude Code FileChanged hook, which runs when a watched file changes on disk, can return in its JSON output. The value is an array of absolute paths. Claude Code uses it as the new dynamic watch list, replacing the current one rather than adding to it. Files named in the hook's `matcher` configuration aren't part of that replacement, because they are always watched. The field is meant for a hook script that examines the changed file and discovers additional files to watch.